**Q: Can I slow down the periodic Claude API request that self-hosted Claude Managed Agents makes? And is it invoking a model each time?**

You can change the pace with `health.check_interval`. Left alone, the server makes this request once at startup and then every 60 seconds. It happens when the Claude API is the inference provider, the service that answers the server's model calls.

No model is invoked. The request asks the Claude API whether the server's credential for model calls is valid, and it runs no inference. It also lacks the three headers found on real model calls, `anthropic-managed-agents-session-id`, `anthropic-managed-agents-agent-id`, and `anthropic-managed-agents-environment-id`, so don't expect them on these checks in your proxy logs.